"The Founder's Playbook: Building an AI-Native Startup," a guide from Anthropic, sums up its chapter "Same job, new rules" in one sentence: "The bottlenecks are no longer what you can build, but what you choose to build." The statement follows the guide's claims that AI compresses quarters into weeks across the Idea, MVP, Launch and Scale stages.